**Should I retry when Claude calls a tool without reasoning first? I assumed thinking always precedes action.**

A retry isn't needed. Under adaptive thinking on the Claude API, a response doesn't always contain a thinking block, and Claude can skip it when the next step is obvious. Anthropic's inventory example on `claude-opus-5-6` illustrates a follow-up turn that opens with a bare tool call and reasons only once the result is back:

```text
> How about MUG-9? Can both share one order?
[tool_use] MUG-9
[thinking] 300 units at 30 a week is 10 weeks. Both come from SUP-2, with a 200-unit minimum.
```

No extra branch is required in your loop. If it appends `response.content` whole and handles each block according to its `type`, a response without thinking passes through like any other.